Two failure sets compared side by side are what settle whether a shopping or merchant agent should adopt a given model. Getting them means running the whole eval suite, not a subset, whenever a model is picked or upgraded through commerce-architecture's model fields. That rule is one row of the run pattern in commerce-evals, a skill that the commerce-builder plugin in the anthropics/commerce-agents repository provides for Claude Code.